A startup's operations engineer set up Claude Desktop on company laptops with a script that copies the local configuration file to each one. The laptops are enrolled in MDM, so he assumed that downloads from SSH hosts were capped, until a teammate saved a very large dataset.

Claude Desktop's `remoteFileDownloads` key was unset. The app falls back to `limited` only where it finds a sign of an administrator, such as a managed profile or policy, or can't check for one. With no sign, unset means `all` (`limited` before Claude Desktop 6.6395.0), even if the organization manages the device. A copied local configuration file, or a configuration that users applied locally, isn't a sign, and neither is MDM enrollment by itself.

To limit downloads, he sets `remoteFileDownloads` to `limited`. Users can't edit a machine-scoped profile or policy, whereas they can change the value in the in-app configuration window.